**My switch on the payload's `type` field always hits the value `"event"`. Where is the real event name?**

One level down, in `data.type`. All Claude Managed Agents webhook payloads (beta) share one structure, and the top-level `type` is `"event"`:

```json
{
  "type": "event",
  "id": "whe_9d5c1f7e...",
  "created_at": "2026-03-18T14:05:22Z",
  "data": {
    "type": "session.status_idled",
    "id": "sesn_01XYZ...",
    "organization_id": "8a3d2f1e-...",
    "workspace_id": "c7b0e4d9-..."
  }
}
```

There are also two `id` fields to keep apart. The top-level `id` (`whe_...`) identifies the event, and `created_at` records when it occurred. Inside `data`, `id` identifies the resource that the event concerns, here a session (`sesn_...`). The `data` object also holds `organization_id` and `workspace_id`.